**I want to configure a cloud client for Claude in Rust before building it, so `Client::builder()` is the entry point, right?**

Not if you rely on default credentials. On a cloud platform client in the Claude API Rust SDK (beta), `Client::builder()` doesn't look for any credentials at all. The entry points that find the default AWS or Google credentials are the platform's `Client::from_env()` and `ClientBuilder::from_env()`. Since you want to set options first, take the second: it gives you a builder and still finds the credentials. Here it is on Amazon Bedrock, after `cargo add anthropic --features bedrock`:

```rust
let client = anthropic::platforms::bedrock_mantle::ClientBuilder::from_env()
    .region("us-east-1")
    .build()?;
```

Models on `bedrock-runtime` only, such as Claude Opus 5.6, need the `bedrock` module in place of `bedrock_mantle`.